**How small does my rejected image need to be?**

No calculation is required after the Claude Messages API refuses an image for being too large to pass unresized. The rejection names the current dimensions and a target, for instance 1920x1080 and 1456x819 on a standard-tier model. That target is the biggest size with the same aspect ratio that all models named on the request will take, so rescaling to it and resending resolves the failure. Alternatively, switch the block to `"oversized_image": "downsize"` and accept automatic resizing. This message comes from blocks whose `transformations` field sets `"oversized_image": "error"`.